**Controllers first, gateway pods second, release third**

Deployments and ReplicaSets are deleted first, gateway pods next, then the release is uninstalled and the remaining pods are listed. This order applies to a compromised Claude Enterprise MCP tunnel that an Owner has already archived. With Argo CD, disable automated sync before starting; with Argo CD or `kubectl apply`, skip the third command. These are the Helm stop commands:

```bash
kubectl delete deployment,replicaset -n mcp-tunnel -l app.kubernetes.io/instance=mcp-tunnel --cascade=orphan
kubectl delete pod -n mcp-tunnel --grace-period=1 \
  -l app.kubernetes.io/instance=mcp-tunnel,app.kubernetes.io/component=gateway
helm uninstall mcp-tunnel -n mcp-tunnel
kubectl -n mcp-tunnel get pods
```